Priya administers Claude inside her company's Slack, and a teammate reports that one support channel behaves differently from the rest. She wants to look at that single channel's configuration from a script.

The Claude API has a beta organization endpoint for this, Get Slack Channel: `GET /v1/organizations/claude_tag/slack_channels/{id}`. It retrieves one Slack channel that has been set up for Claude Tag, together with its settings. Priya puts the channel's identifier, which starts with `slch_`, in place of `{id}` and sends the request. By default the `settings` object in the response holds what the channel itself stores. If she wants the values that apply after the settings levels above the channel are considered, she adds the query parameter `include_inherited=true`.